**Q: I assumed claude-tag-plugins only had four or five integrations, like Jira and Datadog. Is that about right?**

No, the list is much longer. The `anthropics/claude-tag-plugins` repository, which holds plugins for @claude (Claude Tag), lists 19 of them: `asana`, `bigquery`, `claude-tag-data-viz`, `claude-tag-oncall`, `claude-tag-troubleshoot`, `confluence`, `datadog`, `enterprise-search`, `google-drive`, `grafana`, `hubspot`, `jira`, `linear`, `notion`, `pagerduty`, `redshift`, `salesforce`, `sentry` and `snowflake`. Most are named after the SaaS service they connect to. The three whose names begin with `claude-tag-` cover charting, oncall work in Slack, and configuring or debugging @Claude agents. Each one is a separate plugin, so a workspace installs only those it needs.